Lucas is porting his puzzle game to a headset. Next to his chat with Claude he opens the device list, picks the item for adding a new device, and scrolls through the choices twice without finding anything except iOS hardware.

Nothing is broken. In the iOS Simulator pane of Claude Code Desktop, a public beta on macOS, the **Add simulator…** item creates iOS simulators only. An Apple Vision Pro or Apple TV simulator has to be created with Apple's tools, and the place depends on the Xcode version. On Xcode 27, Lucas creates it in Device Hub. On Xcode 26 and earlier, he uses **Window > Devices and Simulators**.

With the visionOS simulator runtime installed and Claude Desktop v18.35363.0 or later, he can then ask Claude to run the game on the Apple Vision Pro simulator.